The shell script works fine. A translation agency's agent on Claude Managed Agents runs it with `bash`, gets a tidy list of a client's page addresses, and then fails to open any of them. Every attempt ends in a `url_not_in_prior_context` error result.

That error result comes from a rule introduced on October 7, 2026: the `web_fetch` tool retrieved only URLs that had already appeared in the session, and some places did not count as an appearance. A URL was rejected if it showed up only in the output of a tool such as `bash`, `read`, or an MCP tool, in an attached document, in the agent's system prompt, or in Claude's own output. Having Claude repeat the list therefore changes nothing. The agency's backend should send the addresses in the text of a `user.message` event.